**My company is bringing our personal Claude accounts into an organization. I still have a usage credit balance, so do I lose it?**

Usage credit purchases on Claude's Pro, Max, and Ultra plans are normally non-refundable, but your situation is an exception if you bought the credits directly from Anthropic. Such credits are refunded when:

- you upgrade to Team in place,
- you move your personal account to an organization, for example with Bring what you can,
- you close the account with Start fresh, or
- the account closes at a domain claim deadline.

The refund doesn't include credits you've already used, which are never refunded.